**Is a resumption token guaranteed for every unfinished batch request?**

*My code for Claude's Message Batches API assumes that anything incomplete comes with a token, since I set `"resumption": {"type": "enabled"}` on every request. Safe assumption?*

It isn't safe. Enabling Resumable Messages (beta, header `resumption-2026-10-08`) doesn't promise a token: a batch request can stop early and return none. Refusals are a firm case, because a refusal in a Message Batch never carries a resumption token and has to be retried as a refused batch request instead.

Have your code check before it reads a token. Look for `resumption` in the message's `stop_details` and confirm that its `type` is `available`. Give results that stopped early without a token their own handling path.